**Q: Awarded breaks are 50 and 200 pieces, and my quote is for 120. I'm guessing the claude-for-manufacturing plugin won't average its way to a price in between?**

Your guess is correct. The supplier-bid contract says that when a quote's quantity matches none of the awarded price breaks, the `quote-build` skill names the gap, does not interpolate between breaks, and asks the estimator which break applies. With the awarded breaks from the contract's worked example:

```yaml
    breaks:
      - { quantity: 50, uom: each, unit_price: 3.10, currency: USD }
      - { quantity: 200, uom: each, unit_price: 2.20, currency: USD }
```

a 120-piece quote would not get a computed figure between 3.10 and 2.20. You would be asked which break to use.